In its notice to non-lawyers, `/ip-legal:fto-triage` (the freedom-to-operate triage skill in Anthropic's claude-for-legal ip-legal plugin) names a professional regulator's referral service as a starting point for finding counsel. It lists the state bar in the US, the SRA or Bar Standards Board in England & Wales, and the Law Society in Scotland, Northern Ireland, Ireland, Canada or Australia, with the local equivalent covering any other jurisdiction. When using such a service, the user is advised to ask specifically for registered patent counsel.